Claude Code 1.0.51 was the release that added support for native Windows, with the condition that Git for Windows is required. The same version of Anthropic's agentic terminal coding tool also added support for Bedrock API keys. These keys are supplied to Claude Code through an environment variable named `AWS_BEARER_TOKEN_BEDROCK`.